**Parallel downloads trade places**

To speed up a transcript search index, a biotech company's developer fetches several local sessions at once from the Claude Compliance API. The threads share one variable for the paging token, and some requests return a 400 `invalid_request_error`:

```text
The page parameter is not a valid cursor for this request.
```

On `GET /v1/compliance/apps/sessions/local/{session_id}/messages`, which serves transcripts of sessions run on users' machines, each `page` cursor is bound to two things: the session and the `order` (sort order) it was issued for. An intact token still fails when it is sent with another session's ID or with a different `order`.

Each thread should keep its session ID, its `order` value, and its latest `next_page` value together, and send that token unmodified only to the session that issued it.